A developer revives a shelved e-commerce description writer and finds several Claude 4-generation model names in its settings. Calls to the Claude API fail for all of them.

Four models of that generation are Retired on Anthropic-operated platforms, meaning they are unavailable and requests to them fail:

- `claude-sonnet-4-5-20250929`: deprecated September 30, 2026, retired November 30, 2026
- `claude-opus-4-1-20250805`: deprecated June 5, 2026, retired August 5, 2026
- `claude-opus-4-20250514`: deprecated April 14, 2026, retired June 15, 2026
- `claude-sonnet-4-20250514`: deprecated April 14, 2026, retired June 15, 2026

Each of these needs replacing with an active model; on the Claude API, the Messages API answers them with a 404 `not_found_error`. For Claude Sonnet 4.5, the recommended replacement is `claude-sonnet-5-6`. Partner-operated platforms keep separate schedules: Claude Sonnet 4.5 is available as a deprecated model on Amazon Bedrock (`bedrock-runtime`).